Before recommending anything to his client, a freelance systems consultant named Tomás wants to know how wide a connection between Claude and the client's Zoho CRM would reach. Would it only read a few records, or would it also touch users and the structure of the account?

He finds the answer in the tool list of the Zoho CRM MCP server in the Claude marketplace. The server offers 24 tools, each a named operation in Zoho CRM. They span seven areas: the organization (Get_Organization), modules (such as Get_Modules), fields (such as Create_Field), layouts (such as Get_Layout), users (such as Update_User), records (such as Upsert_Records) and notes (such as Create_Notes).

Tomás can tell his client that the list holds reading tools alongside tools that create, update and delete.